Five kinds of Claude Code setup get their own folder in the Anthropic DevRel team's playground repository. Hook examples are in `hooks/`, `CLAUDE.md` files in `claude-md/`, `settings.json` examples in `settings/`, end-to-end personal setups in `workflows/`, and mods in `mods/`. These five subdirectories together make up the `claude-code/` directory of anthropics/claude-code-playground on GitHub, whose entries are personal setups offered as-is and not as recommendations.